Hosting your own sandbox is unnecessary if all you want is for Claude to write and run code during a Claude API request. Anthropic's infrastructure supplies a secure, sandboxed container, and your part ends at listing one definition among the request's tools. No schema has to be written and no execution step happens on your side. The feature is the server-side code execution tool, named `code_execution`, and this object goes in the `tools` array:

```json
{
  "type": "code_execution_20260120",
  "name": "code_execution"
}
```